**Q: I keep looking for the place where the agent in the Claude Agent SDK email-agent demo writes button markup. Does it generate HTML for those one-click actions?**

The agent produces data, not markup. According to the demo's Actions Specification (v2), it creates action instances during the conversation by including them in its response. An action instance is a template filled in with exact parameters. The response has `content`, the text the user reads, and beside it an `actions` array of metadata.

For example, `content` might be "I found that ACME Corp's invoice is 15 days overdue. Here's what you can do:", and `actions` would hold an instance of the `send_payment_reminder_acme` template. The backend `Session` class handles this metadata, and the system automatically renders the actions as clickable buttons.